A Claude apps gateway sign-in code has 8 characters drawn from a 20-character alphabet, and it expires 10 minutes after issue. Those properties keep brute-force guessing impractical even when an address may submit 1,000 codes in a 10-minute window. The cap on submissions is still the control that stops one person from guessing another developer's code, so during a large rollout it should go no higher than the estimated sign-in volume calls for. That cap is `rate_limits.device_verify`.